"Aren't we paying for a whole answer nobody reads?" The question comes from a product manager reviewing a beekeeping advisor on Claude Mythos 5.2, which repeats its last request in the background while a keeper is out inspecting hives.

The background call is a prompt cache keep-alive. It re-sends the previous request with `max_tokens: 0` just before the cached prefix's 5-minute lifetime runs out. On Claude Fable 5.2, Claude Fable 5.1 and their Mythos counterparts, such a request produces no output tokens. It resets the entry's timer, and the bill shows only a cache read, priced at 0.025× base input on these models ($0.20/MTok on Claude Mythos 5.2).

The keep-alive must go out with `stream` off. For requests using structured outputs or Message Batches, `max_tokens: 0` is rejected, so those use the 1-hour TTL instead.